**`rate_limit_error` response format in the Compliance API**

`rate_limit_error` is the `error.type` that the Claude Compliance API returns with HTTP 429 when more than 600 requests reach `/v1/compliance/*` in a 1-minute window. An example response:

```http
HTTP/1.1 429 Too Many Requests
date: Tue, 21 Apr 2026 14:38:02 GMT
retry-after: 25
anthropic-ratelimit-requests-limit: 600
anthropic-ratelimit-requests-remaining: 0
anthropic-ratelimit-requests-reset: 2026-04-21T14:38:25Z
```

The headers show a budget of 600, none left, and a 25-second wait. The body's message says the per-parent-organization limit "has been exceeded" and asks you to quote the `request-id` response header when contacting Anthropic support.